**Finding out why a Claude request was slow or expensive**

A Claude request that takes too long or costs too much does not say by itself which step consumed the time or the tokens. That breakdown comes from two vantage points: your process, where the Claude SDK records what it sends, and Anthropic's side, where the Claude API records its work within the request. Both records take the form of OpenTelemetry (OTel) spans. Expect names and attributes to shift from version to version, because SDK spans and API spans were both in beta as of October 13, 2026.